**`File not found` and `No manifest found in directory`**

Claude Code's `claude plugin validate` prints `File not found: <path>` if the path doesn't exist or has no manifest. The fix is to run it against the plugin or marketplace root, meaning the directory that contains `.claude-plugin/`. A related message appears when the directory has no `.claude-plugin/` manifest:

```text
No manifest found in directory. Expected .claude-plugin/marketplace.json or .claude-plugin/plugin.json
```

Resolve that one by creating the manifest or by pointing the command at the right directory.